After rehearsing for a school board debate, a parent volunteer can't remember what he said in which round. His scribbled notes record only that "round two went badly," which gives him little to fix.

The Debate Practice Simulator from the Claude Academy debate practice example keeps that record. It is a React artifact, an interactive tool that Claude builds, and its last phase is the Analysis Phase. This phase shows a performance breakdown with color-coded statistics across all three rounds. It includes a round-by-round history with each challenge, the user's response and the evaluation. It also displays the opposition research brief, Claude's analysis of the strongest counterarguments. The volunteer can ask Claude to build a simulator like this for his topic, so that he can reread a bad round beside its evaluation.